**Everything in the old bucket has aged out. What's left before decommissioning?**

*No workspace uses this Enterprise Frontier Safeguards bucket anymore, and all of its data is past the retention period. I can't delete its storage destination, though. Can I cut off Anthropic's access and move on?*

Not yet. When you stop using a customer-owned bucket for Enterprise Frontier Safeguards (EFS, in beta), the next step is to delete the bucket's storage destination if you can. Since you can't, talk to your Anthropic account team before you remove Anthropic's access to the bucket. Expired contents don't change this: the rule holds even once everything in the bucket is past the retention period.